**Walking through an entire MCP list**

Collecting all of a server's tools over the Model Context Protocol (MCP) can take several round trips. The first `tools/list` call goes out without a cursor, because the client has not yet been given one. Each reply that brings a page of results and a `nextCursor` token is followed by a further list request carrying that token. This repeating exchange is the MCP pagination flow of specification version 2026-07-28.